A travel agency's developer has the approval email from Anthropic after applying through the vendor of a Claude-based itinerary builder. She searches the Verification Portal, Anthropic's program application site, for an agreement to sign so that the retention change takes effect, and finds none.

None is needed. The data retention exemption, under which Covered Models (the models that require data retention) run under the vendor's Legacy zero data retention (Legacy ZDR), comes with no terms to accept. It is available only if the vendor has Legacy ZDR and has completed its own steps with Anthropic.

Approval alone doesn't switch it on, though. She tells the vendor that the agency is approved, and the exemption applies once the vendor moves the agency's requests. She also asks the vendor when that move is done, since that is the point from which the exemption covers the requests.